Each afternoon, an outdoor cinema's Python job decides whether to text ticket holders about rain. The job needs a live lookup every time, and the developer's current approach is a prompt full of capital letters begging the model to check.

The Claude Messages API can require the call. Setting the `tool_choice` type to `tool` and naming a tool defined in `tools` forces Claude to call it:

```python
client = anthropic.Anthropic()

response = client.messages.create(
    model="claude-opus-5",
    max_tokens=1024,
    tools=[{
        "name": "get_weather",
        "description": "Get the current weather in a given location",
        "input_schema": {
            "type": "object",
            "properties": {"location": {"type": "string"}},
            "required": ["location"],
        },
    }],
    tool_choice={"type": "tool", "name": "get_weather"},
    messages=[{"role": "user", "content": "Is tonight's screening in Austin, TX at risk?"}],
)
```

Claude Opus 5 accepts forced tool use, provided manual extended thinking is off. The same request returns a 400 error on Claude Opus 5.6 and 5.5, Sonnet 5.6 and 5.5, Fable 5.2 and 5.1, and Mythos 5.2 and 5.1.